Photos, complete amenity lists and booking options for a holiday home are found on that property's card. To help a traveler reach those cards directly, standout properties are highlighted in the search results. The Novasol plugin for Claude offers this, according to its entry in the Claude marketplace.